**The five Compliance API session endpoints of August 2026**

The Compliance API's session endpoints were added in beta for Claude Enterprise organizations, and all need the `read:compliance_user_data` scope. Three local endpoints came on August 11, 2026, returning an organization-wide list, one session's metadata and its transcript:

```
GET /v1/compliance/apps/sessions/local
GET /v1/compliance/apps/sessions/local/{session_id}
GET /v1/compliance/apps/sessions/local/{session_id}/messages
```

Two remote endpoints, a list and a transcript, had come on August 3, 2026:

```
GET /v1/compliance/apps/sessions/remote
GET /v1/compliance/apps/sessions/remote/{session_id}/messages
```